Marek maintains a shared Linux server, and out of habit he once ran `sudo claude` in a terminal there. Later, trying to continue that conversation from his laptop, he sees `The host says that another user owns or can change that session's file`.

The message comes from `/resume` in a Claude Desktop SSH remote session. It points to the owner or the mode (permission bits) of the session's file under `~/.claude/projects` on the host. Two examples produce it: `sudo claude` wrote the file as root, or the file's mode is `0664`. Marek's case matches the first example. To diagnose the error, he connects to the host, finds the session's file under `~/.claude/projects`, and checks who owns it and what its mode is.